Repeating the full mode instructions on every turn is not part of Anthropic's Python example of an orchestration mode (a session-level switch on the Claude API that makes parallel subagent work the default). The complete text is delivered a single time, at activation, as `MODE_ENTER`. A long session then gets an occasional one-line nudge, `MODE_REFRESH`, spaced by `TURNS_BETWEEN_REFRESHERS = 10`. Deactivation produces exactly one notice, `MODE_EXIT`. These reminders are sent as mid-conversation system messages, so the model and platform must support that feature.